A language-tutoring app carries a large block of lesson instructions, and its developer finds the conversation being summarized earlier than the chat messages alone would suggest. The app uses compaction at a token threshold on the Claude Messages API, and the developer had assumed that cached text wasn't counted.

It is counted. In Anthropic's test on Claude Haiku 5.5, compaction ran at the first request whose whole prompt had reached the trigger, the token count at which summarizing starts. The whole prompt includes the system prompt, cache reads, and cache writes. Additional sessions with a 22,000-token system prompt and a 50,000-token trigger confirmed that the system prompt counts. When picking a trigger, the developer should add the instructions and all cached tokens to the conversation's size, since longer lesson instructions leave less room for chat before compaction runs.